**`session.start` fires again on each module reload**

The `session.start` hook of a Claude Code mod runs before the first prompt and once more every time the module reloads. A loader called from it, one that copies a `$.store` value into `$.state`, therefore writes the stored value over whatever `$.state` holds at that moment. To keep the store from falling behind, the mod saves to `$.store` on every change, as this JavaScript button callback does with `count`, a value defined by `atom`:

```javascript
onPress: async () => {
  const saved = Number((await $.store.get('count')) ?? 0)
  await $.store.set('count', saved + 1)
  await update($, count, () => saved + 1)
}
```